A comic shop's trade-in appraiser gets a reply that looks half done. Claude asked for the shop's own stock lookup and also started a web search for recent prices, yet no search outcome appears. The developer considers discarding the reply as broken.

It is valid on the Claude API. A response can hold a client `tool_use` block (for a tool the app runs) alongside a `server_tool_use` block (for a tool Claude runs internally) that has no result block. That server call isn't complete, and its result arrives in a later response. The app should keep the same `tools` array and reply with a user message containing only the client tools' `tool_result` blocks:

```json
{
  "role": "user",
  "content": [
    { "type": "tool_result", "tool_use_id": "toolu_01", "content": "2 copies in stock" }
  ]
}
```

Text after the results ends the turn early. For a server tool Claude called directly, the request then fails with a 400 error naming the unresolved tool.